**Planning a migration: is there a ceiling on user profiles per Anthropic organization?** *A teammate says we should only register our biggest accounts to stay under it.*

There's no ceiling to stay under. An organization can hold any number of Claude API user profiles, so every end customer can have one. What's limited is how fast you create them. Creation through `POST /v1/user_profiles` is rate limited, and going over the limit gets a `429` error with a `retry-after` header.

For a migration that registers an existing customer base in bulk, contact your Anthropic account team before you begin. They can raise the limit for that job.